Dana chairs a weekly operations call and is tired of remembering to bring her note-taker in each time. She'd like to know what makes Claude show up, and whether there is anything to do first.

In Claude Meetings, Anthropic's beta feature that lets Claude take part in video calls, Claude joins in two cases: when someone adds it, or when someone has auto-join on. Claude saves a transcript of the call, and Anthropic's advice comes before either step: "Before you add Claude or turn on auto-join, make sure everyone on your calls is OK with being transcribed." Dana should check with the people on her calls first, then add Claude or switch on auto-join. Setup steps are in the Help Center.